**Annotated draft: asking Anthropic for approval to offer Enterprise Frontier Safeguards**

A company needs Anthropic's approval before it can offer Enterprise Frontier Safeguards (EFS), a beta feature that places eligible customers' Claude safety data in a bucket held by the company or the customer. Here is a sample inquiry with notes.

> To our Anthropic account team: we serve Claude to our own customers and would like to ask about approval to offer them EFS. [1] Our company is already approved to use EFS itself. [2] We are ready to accept the EFS terms, connect our bucket and create our workspaces. [3]

**[1] Recipient and purpose.** The account team handles approval questions. A company with no account team writes to the Anthropic sales team. If the aim is EFS for your own team's work, this is the wrong request: get EFS for your internal organization instead.

**[2] Prior approval.** If this sentence isn't true yet, apply for EFS first.

**[3] Setup.** Those three actions make up the organization setup, which you do a single time. The EFS terms are the ones that count. A company that accepted only the zero data retention (ZDR) terms follows the User profiles guide instead.

**Check before sending**

- On Claude Platform, accepting the terms gives EFS access only to organizations that don't process protected health information (PHI). A Business Associate Agreement (BAA) with Anthropic makes no exception.
- If your company has both a BAA and Legacy ZDR, leave out any statement that your current organization is free of PHI. Don't confirm it to the account team, and don't confirm it in the Verification Portal. Use EFS in a new organization.